**Decision guide: which MCP proposal covers the extension you care about?**

The Model Context Protocol (MCP) records major changes in numbered Specification Enhancement Proposals (SEPs). Five of them have the type Extensions Track, and all five have the status Final, meaning finalized with a complete reference implementation. Match your interest to the proposal.

- For interactive user interfaces, read SEP-1865, "MCP Apps - Interactive User Interfaces for MCP", created 2025-11-21.
- For discovering servers over HTTP, read SEP-2127, "MCP Server Cards - HTTP Server Discovery", created 2026-01-21.
- For skills, read SEP-2640, "Skills Extension", created 2026-04-23.
- For tasks as an extension, read SEP-2663, "Tasks Extension", created 2026-04-27.
- For events, read SEP-3415, "Events Extension", created 2026-10-05.

**If your question is about extensions in general**, none of those five is the place to start. The mechanism itself is the subject of SEP-2133, "Extensions", a Final Standards Track proposal created 2025-01-21. The lifecycle of an extension is the subject of SEP-3392, "Extension Lifecycle", a Final Process proposal created 2026-09-25.

**If your question is about tasks**, two Final proposals apply. SEP-1686, titled simply "Tasks", is Standards Track and dates from 2025-10-20. SEP-2663, "Tasks Extension", came later and sits on the Extensions Track. Give the number when you cite either one, because "the tasks SEP" could mean both.